**Swapping content in a history without touching system messages**

To give a message new blocks when its role is unknown, TypeScript code on `@anthropic-ai/sdk` v1 can pass system messages through and rewrite the rest:

```typescript
const copy: Anthropic.MessageParam =
  message.role === "system" ? message : { ...message, content: blocks };
```

The earlier unconditional form, `{ ...message, content: blocks }`, ignores that system messages accept fewer block types. Adding blocks, or reading `clear_at` or `output_config` on a beta message, likewise calls for a prior check of `role`.